masnet-configuracion is the skill in the Masnet plugin for Claude that proposes changes to a company's configuration in Masnet. It works only with an Administración (administration) connection. Its description says to use it when the person who administers the company asks to create, change or remove something in Configuración, the settings area, with tags (etiquetas) as one example.